Diego, a freelance developer building a recipe assistant, saved his Anthropic API key with `dotnet user-secrets set`, but his new C# console app has no code that reads it. He is about to write his own settings loader.

The opening lines of the C# Model Context Protocol (MCP) client already do this job. An MCP client is the program that connects to an MCP server and lets Claude use its tools. On .NET 10.0 or higher, `Program.cs` begins with five imports and a host builder:

```csharp
using Anthropic;
using Microsoft.Extensions.AI;
using Microsoft.Extensions.Configuration;
using Microsoft.Extensions.Hosting;
using ModelContextProtocol.Client;

var builder = Host.CreateApplicationBuilder(args);

builder.Configuration
    .AddEnvironmentVariables()
    .AddUserSecrets<Program>();
```

This adds environment variables and user secrets to the configuration. As long as Diego stored the key under the name `ANTHROPIC_API_KEY`, he can read it as `builder.Configuration["ANTHROPIC_API_KEY"]` when he creates the `AnthropicClient`.